# Code review: an inventory agent's thinking loop (Claude API, Python)

The submitted code handles each response from `claude-opus-5-6`, requested with `thinking={"type": "adaptive", "display": "summarized"}` and a `get_record` tool:

```python
print(response.content[0].thinking)
kept = [block for block in response.content if block.type != "thinking"]
messages.append({"role": "assistant", "content": kept})
```

**Comment 1: don't assume the first block is thinking.** With adaptive thinking, a response may contain no thinking block at all. The first response to a follow-up question can consist of a tool call alone. Dispatch on the type, and the missing block needs no special branch:

```python
for block in response.content:
    match block.type:
        case "thinking" if block.thinking:
            print(f"[thinking] {block.thinking}")
        case "tool_use":
            print(f"[tool_use] {block.input['id']}")
        case "text":
            print(f"[text] {block.text}")
```

**Comment 2: return the response whole.** The `kept` filter strips the thinking. Replace it with `messages.append({"role": "assistant", "content": response.content})`.

**Comment 3: the description proposes rewriting old messages between turns.** Please drop that plan. Preserved thinking links every thinking block to what came ahead of it in the conversation, so the history should only grow. These first three comments match the three habits that all agents with thinking need: reading blocks by type, sending responses back intact and appending without editing.

**Comment 4: production readiness.** The description says the surrounding loop exits on any `stop_reason` other than `"tool_use"` and treats that as finished. Add handling for the other stop reasons, `max_tokens` among them, and put a ceiling on how many requests one turn can make.